An organization that uses an AI system under its own authority, outside personal non-professional use, holds the EU AI Act role most common inside companies: deployer. One that builds a system, or commissions its development, and then puts it into service or onto the EU market under its own trademark or name is a provider. These are the definitions as given in the cold-start-interview skill of Anthropic's ai-governance-legal plugin, which offers them to users who are not sure of their role.